**Q: Someone told me `/buddy` is the built-in tutorial for learning Claude Code. Is that the one I should run?**

No, the tutorial is `/powerup`. Claude Code 2.1.90 added `/powerup`, a set of interactive lessons that teach Claude Code features with animated demos. `/buddy` is something else: it arrived one release earlier, in Claude Code 2.1.89, for April 1st, and it hatches a small creature that watches you code. If your goal is to learn the features, run `/powerup`. The `/buddy` command from 2.1.89 gives you the creature, not the lessons.